When a user asks "Can I do this from ChatGPT?" about QuickDesign, the answer given in the quickdesign skill is that MCP works there too. The reasoning offered is that most MCP-aware clients support OAuth, which QuickDesign relies on for login and consent. That statement is made by the skill's MCP reference, and the route it points to is QuickDesign's remote MCP server, which needs no local CLI binary.